To protect `/workspace` volumes from the idle limit on self-hosted Claude Managed Agents, an administrator can script the reset in Python. The script fetches the agent's idle sessions and sends each one an update with no changes, printing the returned `updated_at`. For a paused agent, the moment to run it is after the status becomes `paused` and right before the unpause.

```python
client = Anthropic()

idle_sessions = client.beta.sessions.list(
    agent_id="agent_local_011CYm1BLqPXpQRk5khsSXrs", statuses=["idle"]
)
for session in idle_sessions:
    result = client.beta.sessions.update(session.id)
    print(session.id, result.updated_at)
```

The two Python SDK methods involved are `client.beta.sessions.list` and `client.beta.sessions.update`.